At a bike-share operator, one Terraform project both creates Claude API workspaces and defines the Managed Agents resources for a rider-support agent. An engineer has been switching logins between runs and commenting out half the file each time.

Anthropic's Terraform provider handles this with two provider blocks, each given only the access it needs. The default block has no alias and carries a workspace credential. At a terminal it uses the active `ant` profile, so that profile should be a workspace login. A second block has an alias, and its `profile` argument names the organization-level profile:

```hcl
provider "anthropic" {
  alias           = "admin"
  organization_id = var.organization_id
  profile         = "admin"
}
```

This aliased organization block can't set `workspace_id`. Organization resources and data sources name it in their `provider` line. The default block's Managed Agents resources go in a workspace that must exist before the plan.